An email-triage builder typed a corrected accuracy figure into one round's entry, rebuilt the eval report, and saw the old number still there. A second figure, topic coverage across the whole run, has no per-email value and needs a home too.

In the hillclimb eval report's `state.json` (schema `hillclimb/v2`), a variant's `metrics` map, `{ [metric_id]: number }`, is for summary-only metrics. A metric that appears in `examples[].results` is ignored in this map, because the UI derives its value from the rows. Accuracy is scored per email, so the correction belongs in those rows. Coverage exists only as a summary, so it fits the map:

```json
{ "id": "v2", "metrics": { "topic_coverage": 7.5 } }
```